The address `mcp.windsor.ai` is the connection target given for Windsor.ai's YouTube analytics plugin in the Claude marketplace. That plugin, Windsor.ai for YouTube & Video, delivers channel analytics to Claude through Windsor.ai. The included connector that links to this address goes by the name Windsor Video.